**If I pin an MCP tool list, does my denylist stop working? I disable one tool through `configs` today.**

It keeps working. To pin with the MCP connector, send the `mcp-client-2026-09-15` or `mcp-client-2026-11-21` beta header and copy the `tools` from an `mcp_tool_listing` block into the `tools` field of that server's `mcp_toolset`. The Claude Messages API then skips asking the server, and the response has no listing block for it. The toolset consists of exactly your entries, with `default_config` and `configs` applied on top. Here `echo` is pinned and then disabled:

```json
{
  "type": "mcp_toolset",
  "mcp_server_name": "example-mcp",
  "tools": [
    {
      "name": "echo",
      "description": "Returns the text it receives.",
      "input_schema": {
        "type": "object",
        "properties": { "text": { "type": "string" } },
        "required": ["text"]
      }
    }
  ],
  "configs": {
    "echo": { "enabled": false }
  }
}
```